`event.stop_reason.type == "requires_action"` describes an idle Claude Managed Agents (beta) session whose turn is still open. The value arrives on a `session.status_idle` event and means that a call is waiting on the client, such as a custom tool call that has no result yet. A Python client for async tools, which runs tools in the background, treats this value as a reason to go on reading the stream:

```python
case "session.status_idle":
    # At requires_action, a call waits on you, so keep reading
    if event.stop_reason.type != "requires_action":
        break
```